One of the retailers that a sell-side analyst follows has just released its quarterly numbers and finished its call with investors. The transcript is waiting, the filings are out, her forecasts are now stale and the write-up has not been started. She would like one tool to carry the job from reading to draft.

The Earnings Reviewer plugin in the Claude marketplace includes a component named earnings-reviewer for this moment. According to the plugin's listing, it processes an earnings event end to end in three steps. It reads the call transcript and filings, it updates the coverage model (the financial model kept for a company the analyst follows), and it drafts the post-earnings note. The listing says to use it when a covered name reports, meaning a company already under coverage, as her retailer is.